After a 429 from the Claude API, a client needs to know how long to pause, since a retry sent too early might fail. The wait, counted in seconds, arrives in the `retry-after` response header. Retry code has to allow for that header being absent: some 429 responses omit it, and the spend-cap 429, which signals that the organization has reached its monthly spending maximum, always comes without one.